Tomasz juggled five client projects and kept a text file noting which past Claude Code conversation belonged to which job. Named sessions, added in Claude Code 2.0.64 on December 10, 2025, replaced that file. Inside a session, `/rename` gives it a name. To return to it later, he could resume by name from within Claude Code's interactive prompt (the REPL) or straight from the terminal:

```
/resume <name>
claude --resume <name>
```

The first form runs in the REPL and the second in the shell. Version 2.0.64 also improved the `/resume` screen itself. Forked sessions were grouped together, and two keyboard shortcuts arrived: P to preview a session and R to rename it. Tomasz could use P to check an unlabeled conversation and R to name it on the spot.